**Matching `.env` and `data/` to setup log wording**

Your Docker Compose install of an MCP tunnel for Claude Enterprise keeps its ID and domain in `.env`, as `TUNNEL_ID` and `TUNNEL_DOMAIN`, yet setup errors refer to them by other names. The setup component writes its log in the Helm chart's vocabulary. A file in `data/` appears there as a key of the `mcp-tunnel` Secret. The two `.env` variables appear as `tunnel.id` and `tunnel.domain` respectively.